After a backup model helped a customer resize a sweater pattern, the developer of a knitting app decides to let it finish the session. He copies the first request, swaps in a hard-coded model name, and the API rejects it.

On Claude API message threads (beta header `message-threads-2026-08-12`), moving a conversation to the fallback model takes a new create request with the full conversation and the `server-side-fallback-2026-07-01` beta header. Three details matter. Take `model` from the `fallback_message` entry in the response's `usage.iterations`, which names the model that answered. Omit `fallbacks`. Send only parameters that this model accepts.

The last point is easy to miss. The fallback attempt might have run with settings other than the ones he sent, so its success doesn't show that his original values are valid for that model. A correct request is stored at once, and the thread stays on the fallback model.